**Which Zoom scope to request for recordings, webinars or reports**

Viewing reports through the Zoom REST API is done with the OAuth scope `report:read:admin`. For webinars, reading their data needs `webinar:read` and managing them needs `webinar:write`. Recordings follow the same read and write split: accessing them takes `recording:read`, and managing them takes `recording:write`. All five are named as common scopes in the Zoom plugin's authentication-flows guide, part of Anthropic's knowledge-work-plugins repository.